**Blocked downloads and security tools during a Claude Desktop rollout**

Two device conditions call for extra steps when rolling out Claude Desktop on third-party (3P), the setup that runs Claude Desktop in third-party inference mode. If binary-authorization or EDR software is running, administrators have to allow certain Claude Desktop programs in that endpoint security software. If a device has no way to connect to `downloads.claude.ai`, the route to follow is called offline installation.